Seeing zero canceled requests after canceling a batch in the Claude Message Batches API is a possible outcome. The system may complete in-progress work that it cannot interrupt before the cancellation is finalized, and if the batch's requests were of that non-interruptible kind, none of them may be left to cancel. This caveat applies to the Cancel a Message Batch endpoint, `POST /v1/messages/batches/{message_batch_id}/cancel`.